A hypertension researcher measures success as the average change in blood pressure after six months and must justify how many patients to recruit. This is a continuous endpoint, and the sample size section (9.2) in Anthropic's clinical-trial-protocol skill lists what to state for it.

The expected mean difference between groups comes first, citing 2-3 similar trials that informed the assumption. The common standard deviation follows, also based on similar trials. The statistical test is a two-sample t-test or ANCOVA adjusting for baseline. Two-sided alpha is typically 0.05, power is typically 80%, and the allocation ratio is 1:1 unless a different ratio is specified. The paragraph ends with the calculated sample size per arm and the total for both arms, taken from `n_per_arm` and `n_total` in the calculation.